**Engineering standard: long Claude outputs in our Go, C#, Java, PHP and Rust services**

*Rule.* A service that calls the Claude Messages API with a large `max_tokens` value uses its SDK's streaming call, even when no user watches the text appear.

*Reason.* The Anthropic SDK requires streaming for such requests in order to avoid HTTP timeouts. The streaming call holds the HTTP connection open with server-sent events. An accumulation helper, which is the SDK utility that gathers every event of a stream, then produces one complete `Message`. That object is identical to the result of the ordinary create call, so a service that only needs the finished answer writes no event handling of its own.

*Approved names for each SDK.*

| SDK | Open the stream | Collect the events | Same result as |
|---|---|---|---|
| Go | `.NewStreaming()` | `message.Accumulate()` | `client.Messages.New()` |
| C# | `.CreateStreaming()` | `.Aggregate()` | `client.Messages.Create()` |
| Java | `.createStreaming()` | `MessageAccumulator` | `client.messages().create()` |
| PHP | `->createStream()` | `MessageAccumulator` | `$client->messages->create()` |
| Rust | `.create_stream()` | `.accumulate()` | `client.messages().create()` |

*Notes for reviewers.* Several names are easy to confuse. C# and Java differ only in capitalization: `.CreateStreaming()` against `.createStreaming()`. PHP uses the shorter `->createStream()`, and Rust writes the snake-case `.create_stream()`. Java and PHP share the helper name `MessageAccumulator`. Java and Rust share the non-streaming form `client.messages().create()`, but Rust collects events with `.accumulate()`. Go's helper is capitalized, `message.Accumulate()`, and C# is the only one of the five that calls it `.Aggregate()`.